**How many tenants a Claude for Government allowlist can name**

Sixty-four is the largest number of tenant IDs that a Claude for Government tenant restriction accepts in one allowlist. An administrator whose proxy injects 65 or more IDs will find those requests failing with HTTP 400 and `tenant_restriction_header_invalid`, because an oversized list is treated as a malformed header. The cap applies to the comma-separated value of `Anthropic-Allowed-Tenant-Ids`, the header that the proxy adds to outbound requests.